The estimate for a veterinary wholesaler's stock-checking agent has a blank line labeled "infrastructure." Its author assumed that installing Anthropic's SDK would also provide somewhere for Claude to click and type, and now needs to know what the team must bring.

The browser and computer toolsets, in beta in the Python and TypeScript SDKs, divide the work in two. On its side, the SDK connects Claude to the browser or desktop, runs the loop, and applies whichever checks the developer configures, such as a URL policy for `navigate` or an approval callback.

Everything that physically does the browsing falls to the developer: the browser or desktop itself, plus a driver, which is the code that operates it. The driver need not be written in-house. A provider's driver is the usual starting point, and a custom one is possible if none fits.